**When the `build-mcp-server` skill recommends prompts**

The `build-mcp-server` skill, part of the `mcp-server-dev` plugin in anthropics/claude-plugins-official, recommends Model Context Protocol (MCP) prompts for canned workflows that users run repeatedly. A prompt is a parameterized message template that the host shows as a slash command or menu item. The skill's reference gives `/summarize-thread`, `/draft-reply` and `/explain-error` as examples and sums prompts up as "Near-zero code, high UX leverage."